Drafting welcome emails and signup copy, running A/B tests on offers, and counting confirmed subscribers are tasks a marketer might hand to Claude through a plugin. The Claude marketplace listing for Email List Growth - Automations.app states that this plugin does all of them, as part of its set of 16 skills for growing an email list.